The Enterprise Admin Console keeps needing four hosts after an organization's import into Claude Desktop on 3P, the desktop app on a third-party inference provider: claude.ai, hcaptcha.com, *.hcaptcha.com, and api.anthropic.com. Of the hosts the import wizard uses, only storage.googleapis.com isn't required for the console. Organizations that use MDM or a bootstrap server should check the Telemetry and egress documentation before closing claude.ai and api.anthropic.com, because auto-updates and other features can also use them.